**The tool `description` in programmatic tool calling**

A tool's `description` should detail its output format when the tool is used for programmatic tool calling, the Claude API feature in which Claude's code calls tools from a code execution container (version `code_execution_20260120` or later). If the description says that the tool returns JSON, supported models such as `claude-opus-5-6` attempt to deserialize and process the result in code. More detail about the output schema helps Claude handle the response better.

```json
"description": "Execute a SQL query against the sales database. Returns a list of rows as JSON objects."
```